The ticket on a meal-kit company's board reads: "Show Anthropic staff views of our data in the internal admin panel." The developer who picks it up uses Claude Platform directly and doesn't know which credential the job calls for.

Those views are recorded by Access Transparency and delivered through the Activity Feed of the Compliance API. Reading them takes a key that can read that feed. The steps are:

1. Set up the Compliance API, which must be on for the events to be readable.
2. Create either a Compliance Access Key or an Admin API key that can read the Activity Feed.
3. Read the `anthropic_access` events from the Activity Feed.

This procedure doesn't apply to Claude Platform on AWS. There, each request is signed with AWS credentials in place of a Compliance API key.